A nightly backup script written by Dev, an engineer at a media company on Claude Enterprise, saves every plugin release into one folder. Some mornings the folder holds fewer files than expected, because later downloads overwrote earlier ones under the same name.

The cause lies in how the Download Plugin Version Archive endpoint of Anthropic's Plugins API names its response. The body is the archive itself, with `Content-Type: application/zip`, sent as an attachment whose filename comes from the plugin's name. That filename is not unique. Dev should build each saved name from the plugin ID and version ID in the request path:

```bash
curl https://api.anthropic.com/v1/organizations/plugins/$PLUGIN_ID/versions/$VERSION/content \
    -H 'anthropic-version: 2026-10-21' \
    -H "Authorization: Bearer $ANTHROPIC_API_KEY" \
    -o "$PLUGIN_ID-$VERSION.zip"
```

The Plugins API is limited to Claude Enterprise organizations without HIPAA readiness enabled.